With async tools, `end_turn` in the Claude Messages API's `stop_reason` field is not proof that all work has finished. A tool call that the application answered with `status: "running"` may still be in progress, and its result is sent once it's ready. If the response is also empty while such a call is unfinished, skip the "Please continue" prompt and use the async tool procedure for empty responses.